**What actually has to exist in my Anthropic organization for AKS federation?**

*Hi all! Cluster is set up, managed identity done, pods labeled. I want a checklist of the Anthropic-side objects so I can hand it to whoever admins our Claude Console.*

There are three for Entra Workload Identity on AKS:

- A **federation issuer**, which registers your Microsoft Entra tenant's issuer URL.
- A **service account**, which the rule targets.
- A **federation rule**, which matches the claims in the Entra token.

Your admin can create all of them in one pass. In the Claude Console, open the Workload identity page at `platform.claude.com/keys/workload-identity`, click **Connect workload**, and pick the **Microsoft Entra** tile. The wizard steps through the issuer, the service account and the rule. Sending the same values to the Admin API works too.